**`restart: always` on a self-hosted runner**

`restart: always` is the restart policy in the Docker Compose recipe for a Claude Code self-hosted runner, the process that runs cloud sessions in your network. It brings the runner back after any exit: a crash, or the normal exit that follows a drain (the runner's graceful shutdown). Docker restarts the same container with its writable layer intact, so the runner returns on a reused filesystem, while hardening guidance calls for a fresh one. Use the recipe for evaluation. For production, recreate the container per run or use an orchestrator that does. Self-hosted environments are a public beta for Team and Enterprise plans.

```yaml
    restart: always
```